**Q: I figured reaching the turn limit in the Claude Agent SDK just ends the loop quietly. Why did my Python container exit with an error?**

Reaching the limit isn't silent. When a task finishes within the turn limit (`max_turns` in Python, `maxTurns` in TypeScript), `query()` yields a result message whose `subtype` is `success`. When the task runs into the limit, that `subtype` is `error_max_turns`, and `query()` raises an error right after yielding the message. If the container has to exit cleanly, put the loop inside a try block:

```python
import asyncio
import os

from claude_agent_sdk import ClaudeAgentOptions, query


async def main():
    try:
        async for message in query(
            prompt=os.environ["TASK_PROMPT"],
            options=ClaudeAgentOptions(max_turns=20),
        ):
            print(message)
    except Exception as error:
        print(error)


asyncio.run(main())
```